For a generated tone to continue across audio chunks, each chunk has to resume where the previous one ended. The Zoom plugin's Windows Video SDK example handles this with a static counter that advances by the number of samples written:

```cpp
static int phase = 0;
// ... write samples ...
phase += samples;
```

Every 16-bit sample equals `amplitude * sin(twoPi * frequency * t)`, with `t` derived from `phase + i` and the amplitude fixed at 16000, roughly half volume. The function doing this is `VirtualMic::GenerateSineWave`.